**Q: Our team has a standard RFC template. My understanding is that with doc-coauthoring I can hand it over as either a link or a file. True?**

True. Anthropic's doc-coauthoring skill, in the anthropics/skills GitHub repository, covers this in its first stage, Context Gathering. When a user provides a template or mentions a doc type, the skill tells Claude to ask whether they have a template document to share. If you supply a link to a shared document, Claude is to fetch it with the appropriate integration, meaning a connected tool such as Google Drive or SharePoint. If you provide a file, Claude is to read it. Since an RFC is a doc type, mentioning it is enough to prompt the question about a template.